A woman who inherited her aunt's candle shop suspects the listings are weak but cannot say which parts are wrong. She wants a concrete checklist instead of a vague feeling.

The catalog refresh in the `seo-ai-visibility` skill, part of Anthropic's Small Business plugin, gives one. It scores four fields on each product, and each field gets a pass or a fail with a reason:

1. Title
2. Description
3. Image alt text
4. SEO title and description

A fifth check looks for duplicate descriptions. The skill's guidance notes that stores routinely have the same paragraph on forty products, so Claude flags the clusters, meaning the groups of products that share the same text. If a dozen of her candles carry one copied blurb, that group shows up as a cluster alongside the per-product results.